**`compaction` block: the point for resuming a message thread**

A `compaction` block marks where a conversation can return to a message thread (Claude Messages API beta, header `message-threads-2026-08-12`). This concerns conversations using the `compact_20260112` edit that dropped `thread` because an async tool call was still running at an earlier block. Go on without `thread` until a later block meets two conditions: it has a summary, and no call is running at it. Then start the next thread from that block alone.